A documentary studio's research assistant drafts episode outlines with Claude Fable 5.1. The producer asks the developer what moving to Claude Fable 5.2 would add to the monthly bill.

At equal token counts it subtracts. Claude Fable 5.2 costs, per million tokens (MTok), $8 for base input, $40 for output, $10 for writing a prompt prefix to the 5-minute prompt cache, $16 for the 1-hour cache, and $0.20 for cache hits and refreshes. Claude Mythos 5.2 has the same prices but is limited availability, open only to organizations verified through Anthropic's verification programs.

Every one of those rates undercuts the Claude Fable and Claude Mythos 5.1 and 5 models, which charge $10, $50, $12.50 and $20, with cache hits at $0.25 on 5.1 and $1 on 5. Ten million input and two million output tokens drop from $200 to $160.